Between each database query, a bookkeeping agent should stop and consider what it just found before choosing the next one. The developer, working on the Claude API, has been inserting "reflect on this result" messages by hand after every tool call and keeping a spreadsheet of how many reasoning tokens each reconciliation might need.

Both habits can go once adaptive thinking is turned on:

```
thinking: {type: "adaptive"}
```

Under adaptive thinking, Claude sets the depth of its thinking per request, and it automatically interleaves thinking between tool calls. Interleaving means that reasoning can happen after one tool result arrives and before the next call is made, which is the step the developer was forcing manually. There is also no token budget to tune, so the spreadsheet has nothing left to estimate. Before switching, the developer checks that the Claude model in use supports adaptive thinking.